**Checking pipeline, genome and options before execution**

Is the suggested pipeline correct? Does the genome reference match the organism? Are extra pipeline options needed? These three questions are to be settled before a suggested nf-core command is executed on data downloaded from GEO/SRA. Once they are answered, the work moves back to Step 1: Environment Check of the main SKILL.md workflow. This review is the decision point in Step 5 of the GEO/SRA acquisition guide, which belongs to the nextflow-development skill in Anthropic's bio-research plugin.